A senior analyst has built a time-saving AI routine for herself and wonders whether to keep it on her own machine or pass it around. Sejal Parikh, Staff Product Manager at HubSpot, answered this for her team when using Claude Cowork. She said her biggest shift was thinking about skills, the workflows built for repeatable tasks, as team assets rather than personal ones. Her reasoning was direct: if a workflow saves her 30 minutes a day, her whole team probably needs it too. In practice, Parikh's team at HubSpot shares its skills for repeatable tasks so that anyone on the team can use them.